**`allowedProviders` set to `["anthropic"]`**

`allowedProviders` is a Claude Code key for a managed settings file or MDM policy. Setting it to `["anthropic"]` blocks LLM gateways:

```json
{
  "allowedProviders": ["anthropic"]
}
```

Claude Code then refuses to start any session that uses an LLM gateway. It also refuses sessions that use a cloud provider such as Amazon Bedrock, so the block covers more than gateways. This requires Claude Code v2.1.285 or later.